Gareth runs a small music-education festival on Zoom Events. He wants to add a student pass, change the general pass, drop an unused one, and ask students a sign-up question that other attendees will not get. His developer asks which permission the app requires.

The Zoom plugin's classic OAuth scopes reference, in Anthropic's knowledge-work-plugins repository, points to `zoom_events_ticket_types:write`, described as "View and manage event ticket types". A scope is a named permission that an app requests through OAuth.

Five APIs are associated with it. Create an event ticket type adds the student pass, Update ticket type for an event changes the general pass, and Delete a ticket type removes the unused one. Update registration questions for ticket type handles the student question, while Update registration questions for an event changes the questions at event level.